**Activities compared with outcomes in Claude Code, Level 2**

Anthropic describes its Claude Code, Level 2 workshop in two ways: by what participants do during the session and by what it says they leave with. Three of the activities line up with a stated outcome.

| Activity in the session | What Anthropic says attendees leave with |
|---|---|
| Have Claude Code write failing tests from the project's spec, then build until they pass, with fewer stops for approval | Their own project specced, and its first piece built, tested and in a reviewed pull request |
| Write a REVIEW.md file and set up automated code review in GitHub | A REVIEW.md and automated code review on every pull request |
| Put recurring work on a schedule | A scheduled run that has work waiting each morning |

The three rows differ in reach. The tests-first handoff applies to the participant's own project, and the outcome that Anthropic names is its first piece. Automated review is broader, since the aim is for all pull requests to be reviewed and not only the participant's. Scheduling covers the hours before the user logs on: overnight, Claude Code triages new issues and opens draft pull requests for the small ones.

A fourth outcome looks beyond the session. Anthropic says that each attendee also leaves with a next project to hand off to Claude Code and one measure to track for 30 days.